Yuki is building a summary of everything Claude looked at in each round of work, and she needs both the arguments and the results in one place. A Claude Code `PostToolBatch` hook, which runs once after all tool calls in a batch have resolved, receives the common input fields plus a `tool_calls` array. Every element describes one call:

```json
{
  "hook_event_name": "PostToolBatch",
  "tool_calls": [
    {
      "tool_name": "Read",
      "tool_input": {"file_path": "/.../ledger/accounts.py"},
      "tool_use_id": "toolu_01...",
      "tool_response": "1\tfrom __future__ import annotations\n2\t..."
    }
  ]
}
```

Her script loops over the array and reads `tool_name`, `tool_input`, `tool_use_id` and `tool_response` from each entry. The `tool_response` value holds the content of that call's `tool_result` block. It can be a serialized string or a content-block array, so Yuki's code should handle both forms.